Knowing what comes with the install

Mei-Lin is a freelance developer who keeps a tidy laptop and likes to know what a tool brings with it. A client manages its APIs in Treblle and has suggested that she add the matching plugin to Claude. She wants a list of the parts and wants to know whether any of them runs locally.

The "What's included" part of the Treblle plugin's listing in the Claude plugin marketplace names two components. The first is called Treblle, and it is marked "Runs on your computer," so that part operates on Mei-Lin's own machine. The second is called api-discovery, which checks Treblle for APIs and endpoints that already exist before new ones are built. The plugin as a whole gives read-only access to Treblle data such as APIs, requests, specifications and governance reports.